A developer maintaining a homemade gateway is writing rules to guess which upstream failures are worth another attempt. She intends to drop the upstream's own hint and let her rules speak to Claude Code instead.

She can skip that work for this header. A Claude Code gateway should relay the upstream's `x-should-retry` response header with its value untouched. The value `true` labels the response as retryable, and `false` labels it as not retryable:

```
x-should-retry: false
```

Claude Code treats the header as one input among others when it decides whether to retry a failed request, so the value isn't the whole decision. Her gateway's part is simply to copy whatever the upstream sent, neither removing the header nor substituting a value of its own.